Support agents at a software company report that Claude seems to open on a different model than it did last week. Their platform engineer, Dmitri, has been comparing old screenshots of the admin settings to work out what moved.

The Claude Compliance API activity feed keeps a direct record. `org_model_default_updated` means an administrator changed a default model setting for the organization or for a role:

```
GET /v1/compliance/activities?activity_types[]=org_model_default_updated
```

The `action` field says whether the default was set or cleared, with the values `"set"`, `"cleared"` or `"unspecified"`. When the action is set, the optional `default_model` field names the chosen model. Since that field is an optional string or null, Dmitri's Python script reads it defensively from each parsed record:

```python
if activity["action"] == "set":
    print("Default model:", activity.get("default_model"))
elif activity["action"] == "cleared":
    print("Default model cleared")
```